**Before I plan a `v1beta1` migration, what should I actually inspect to see if our self-hosted Claude Managed Agents setup on GKE is affected?**

Run two checks for the Agent Sandbox add-on's `v1alpha1` API. The first covers the cluster. Print the stored versions of the sandbox custom resource definition:

```bash
kubectl get crd sandboxes.agents.x-k8s.io -o jsonpath='{.status.storedVersions}'
```

Repeat it for `sandboxclaims`, `sandboxtemplates`, and `sandboxwarmpools`. Those three names are each followed by `.extensions.agents.x-k8s.io`.

The second covers each environment's install of the sandbox chart:

```bash
helm get manifest cma --namespace cma
```

Use that environment's own Helm release and namespace, and read the API version of the `SandboxTemplate` object in the output. If either check shows `v1alpha1`, you need to migrate.